**Q: What's the switch for making Claude Sonnet 5.6 skip the reasoning step and answer straight away? The older Sonnet let me do that.**

There isn't one. Claude Sonnet 5.6 (`claude-sonnet-5-6`) shipped on December 21, 2026 with thinking always on. This differs from Claude Sonnet 5.5, where code could turn thinking off, and Anthropic named that pattern as one that can break when the code moves to Sonnet 5.6.

Search your codebase for requests that disable thinking and update them before changing the model ID. Review the effort setting at the same time, because its default on Claude Sonnet 5.6 is `medium`, where Claude Sonnet 5.5 defaulted to `high`. The Claude Sonnet 5.6 migration checklist is the step to complete before you switch.